Data retention is a required property of the Claude Platform workspace used with customer-managed encryption keys (CMEK) on AWS KMS: the workspace has to retain data. A newly created workspace is the better choice, though an older one can also be used. The reason for the preference is that data which already exists stays under Anthropic's key.